# Exercise: find what's wrong in this gateway configuration

A team runs a self-hosted Claude Managed Agents server behind its own model gateway, which accepts `anthropic-messages` requests and forwards all fields and betas. The team wants three things: a fixed flag on every model call, a header that is unique to each call, and models that keep their reasoning. This fragment is their first attempt, with the other required gateway settings omitted:

```yaml
inference:
  provider: gateway
  headers:
    x-internal: true
    x-call: { from: session_id }
```

Find three problems before reading on.

## Solution

1. **The server won't start.** `inference.headers` is a file-only map of header names to values, and each fixed value must be quoted. YAML doesn't read a bare `true` as text (nor `0042`), and the server refuses such a value at startup.
2. **`x-call` repeats across calls.** A `{ from: <source> }` value labels calls so that usage can be metered by agent or person. `session_id` gives the session's ID, and the ID of the model call itself is `request_id`. Two related sources are `environment_id`, for the session's environment, and `agent_id`, which reports the session's agent even when a subagent makes the call.
3. **Thinking binding is off.** `inference.thinking_binding` defaults to `true` elsewhere but to `false` with `gateway`. This gateway forwards the `thinking.block_binding` field and the `thinking-binding-controls-2026-08-01` beta, so the setting should be on. While it is off, models that omit thinking text by default lose earlier reasoning with no error.

```yaml
inference:
  provider: gateway
  thinking_binding: true
  headers:
    x-internal: "true"
    x-call: { from: request_id }
```